Enterprise Frontier Safeguards (EFS), in beta for Claude, should be used in a new organization when a company has both a Business Associate Agreement (BAA) with Anthropic and Legacy Zero Data Retention (ZDR). Such a company should not confirm that its current organization is free of protected health information (PHI). That applies to both channels: the Verification Portal and the Anthropic account team.